**Linking organizations for Enterprise Frontier Safeguards**

Linking in the Verification Portal connects a Claude organization to an approved company, and on Claude Platform it's a prerequisite for Enterprise Frontier Safeguards (EFS, beta): an unlinked organization can't use EFS. The company can also pick a new organization during setup. In that case, the portal usually creates it at the point when the company accepts the EFS terms. A link can't be undone by the customer.